Mobile-purchased Claude subscriptions, meaning plans bought through Claude for iOS or Claude for Android, are eligible for the monthly Claude API credits that accompany Max, Ultra, and Team plans. The plan itself still has to be an eligible one, so Free, Pro, and Enterprise remain excluded. The claim takes place on claude.ai in a web browser, where the subscriber links a Claude Console organization to receive the credits.